Two freelancers are joining a tabletop-miniatures marketplace for one quarter to work on its Claude-powered listing helper. The CTO wants their access to one workspace written down in code and easy to take away, and thinks of listing herself in the same file for completeness.

For the freelancers, the Anthropic Terraform provider's `anthropic_workspace_member` resource fits. It is meant for people whose organization role is one such as user or developer. When the contract ends, `terraform destroy` on the resource removes the user from the workspace.

The CTO should leave herself out if she is an organization admin, and the same goes for anyone who is a billing member. Both kinds of member already hold a role in every workspace, so there is nothing to grant. The API rejects adding them to a workspace, and it rejects removing them from one.